AI agents that carry a customer conversation from start to resolution, with people stepping in for the exceptions from one shared inbox: this is the division of labor that Richpanel describes for its product. The intended audience, by the company's own account, is support teams that have outgrown the helpdesk they were using. Richpanel labels this design an AI-native helpdesk on its Claude marketplace listing, Richpanel AI.